**Q: What should my app tell a linked customer for `user_profile_not_billable` versus `linked_organization_spend_limit_reached`?**

They point to different problems in Claude Platform's Linked billing (beta). `user_profile_not_billable` can mean that the customer's Claude organization can't be billed, for example because billing was never set up there. `linked_organization_spend_limit_reached` has three possible causes: the customer's spend through your app hit their cap, their organization hit its own monthly spend limit, or no credit on their account can pay. For the first code, asking the customer to check their organization's billing setup is a reasonable start. For the second, mention the cap, the monthly limit, and credit, since any of them triggers it. On `/v1/messages`, both codes arrive in `error.details.error_code`.